Answering Service Care is a plugin listed in the Claude plugin marketplace on claude.com. Its maker is the company of the same name, Answering Service Care. The marketplace listing describes the plugin as a way to work with an Answering Service Care account, covering messages, follow-up To Dos, on-call details and the account balance. The listing also includes a link to view the plugin's source.